Server tools are web search, web fetch and code execution. In Claude for Foundation Models, the beta Swift package for Apple's OS 27 betas, they execute on Anthropic's infrastructure within a single round trip, and the Foundation Models framework has nothing to call on the device. Each `ClaudeLanguageModel` gets its own set:

```swift
let model = ClaudeLanguageModel(
  name: .sonnet5,
  auth: auth,
  serverTools: [
    .webSearch(maxUses: 5),
    .codeExecution,
  ]
)
```

`auth` is the credential setting for the model.